**One design for app, web, and mobile Contact Center integrations**

A team building for Zoom Contact Center may target an app, a website, or a mobile device. One stable pattern is intended to cover all three, and it splits the work into four layers: the Integration Surface, the Engagement State Layer, the Channel Service Layer, and the Persistence Layer. This four-layer pattern comes from the partner-built Zoom plugin for Claude, in the file `partner-built/zoom-plugin/skills/contact-center/concepts/architecture-and-lifecycle.md` of the anthropics/knowledge-work-plugins repository, titled "Contact Center Architecture and Lifecycle."